The NetworkPolicy that protects the Kubernetes pod of Claude Code's self-hosted Agent Proxy, named `agent-proxy-network` in the example, has a fixed order for removal. Stop the proxy first, and remove the policy only after that. Before you start the proxy again, apply a fixed policy. The policy limits which pods can connect to the proxy and which address ranges the proxy can reach.